**Q: Where does a claude-for-manufacturing NCR put the number of parts that might be bad, and how is that scope categorized?**

The number goes in `qty_suspect`, a required field in the plugin's contract for the nonconformance report (NCR). It records the scope, not just what was found. The category goes in `scope_basis`, a required enum that takes one of five values: `single_part`, `lot`, `production_run`, `production_window` or `widened_incomplete_traceability`. The contract also requires `traceability_complete`, a boolean. All three fields belong to the affected-quantity part of the record that `ncr-writeup` hands to `root-cause-capa`, and they are separate from `qty_found`, which counts only the parts that were found.